Kenji works on an agent integration that speaks both the Model Context Protocol (MCP) and the Agent Client Protocol (ACP). He has tracing working on the MCP side and wonders whether the ACP side has anything written down on the same topic.

MCP proposal SEP-414 (created 2025-04-25) points to it. The proposal documents how OpenTelemetry trace context is propagated in MCP, using the keys `traceparent`, `tracestate` and `baggage` in the `_meta` field with W3C Trace Context and W3C Baggage value formats. It notes that equivalent documentation changes for ACP are in agentclientprotocol/agent-client-protocol#297.

Kenji can open that ACP pull request, number 297, for the ACP side of his integration. For the MCP side, the current MCP specification is authoritative, because SEP-414 is kept only as a record of the accepted design.